How autonomously can an AI agent run, and how broadly can it empower people across the business? Those two questions are the dimensions Rakuten says it uses to evaluate what an agent is worth. One looks at the agent's independence in operation, and the other looks at its reach among the people who work throughout the company. Rakuten states this pair of measures in the description of its session on "AI-nization" at Code with Claude.